# Sandboxing and the iOS Simulator tools in Claude Code Desktop

Claude Code Desktop's iOS Simulator pane, in public beta on macOS, streams a simulated device next to the conversation, and Claude operates the device through simulator tools. Some of that work happens on the Mac outside the sandbox, so sandbox settings restrict the tools. How much is restricted depends on where the settings live.

**In user, project, or local settings.** With both Bash sandboxing and strict sandbox mode on, the tools decline to build, run, or open a URL, since those actions would run outside the sandbox. Testing remains possible: the developer starts the app on a simulator from Xcode, then has Claude tap, type, and take screenshots there.

**In managed settings.** From Claude Desktop v5.1231.0, the tools are off when an organization sets both `sandbox.enabled: true` and `sandbox.allowUnsandboxedCommands: false`. The pair counts in two places. One is claude.ai, meaning server-managed settings the desktop app has fetched. The other is the Mac, meaning the `com.anthropic.claudecode` MDM profile or, when no such profile sets a policy key, the managed settings file. The person at the keyboard can still tap in the pane.

**The administrator's exception.** Setting `allowMobileSimulatorToolsOutsideSandbox` to `true` brings the tools back without dropping the sandbox requirement. Because the app checks claude.ai and the Mac independently, the key must appear everywhere both `sandbox` keys do. As its name indicates, build scripts and apps that Claude then runs with the tools execute on the Mac outside the sandbox. The tools also stay off while `disableMobileSimulatorTools` is `true` or `allowedWorkspaceFolders` is set on the Mac.